A pastry chef on Claude Max had often discussed menu ideas with Claude. During a research interview in December 2025, Claude seemed to know about her bakery before she mentioned it. She then wondered whether her interview answers would shape the replies she got in ordinary chats afterward.

The interview ran on Anthropic Interviewer, the research survey tool on Claude Free, Pro and Max, and the familiarity is explained by the Memory feature. For sessions completed in December 2025, Claude may access information from a person's previous conversations during the interview if that person has enabled Memory. The flow goes in one direction only. Her interview responses are not added to her Memory, and they are not used to personalize her future conversations with Claude.